**If one of my services starts using message threads, do my other Claude API calls lose their ZDR eligibility?**

No. Message threads, a beta Messages API feature that keeps a conversation on the server between turns, are not eligible for zero data retention (ZDR), but that status applies to threads alone. Your use of other ZDR eligible features is unaffected.

For the requests that do include `thread`, the handling is specific. The API keeps the thread in memory, encrypts it under a server-managed key, and never writes it to durable storage. Deletion happens no more than 1 hour after the thread's last use, so the limit counts from the last use and not from creation.